Some systems act on the content of the email they receive: an inbox run by an AI agent, an automated support handler, or a pipeline that turns emails into tasks. Any workflow processing untrusted inbound email falls into the same group. For building systems of this kind, the Resend plugin in the Claude plugin marketplace provides a skill named `agent-email-inbox`.